**Q: My understanding is that Claude on Vertex AI always outputs the single most likely next word. Correct?**

That's not how it works. In the generation stage of a request on Google Cloud's Vertex AI, Claude takes the contextualized embeddings (lists of numbers for each token, adjusted to fit the surrounding words) and passes them through an output layer. That layer produces a probability for each possible next word.

As an illustration, the probabilities might be 30% for "Quantum", 23% for "Great", 19% for "Are", 10% for "What", 10% for "This", and 8% for "To". Claude doesn't always pick the highest one. It uses a mix of probability and randomness, which makes its responses more natural and varied.